**How long does my storage get to take in a file that Claude uploads through my connector? I'm setting timeouts and don't want to guess.**

Three limits apply to uploads under the experimental MCP files extension (`io.modelcontextprotocol/files`), and exceeding any of them fails the upload:

- **Total time to receive the file and respond:** your storage gets the longer of 80 seconds, or 30 seconds plus 1 second for each 4 MiB. A 400 MiB file gets 130 seconds.
- **Time to respond after the last byte:** the limit is 60 seconds, and that time also counts toward the total.
- **Pause in reading:** your storage can't stop reading the upload for more than 30 seconds.

In a Claude chat, both calls of an upload and all their files must also finish in about 200 seconds.